The Claude Code Security Reviewer, the GitHub Action in the anthropics/claude-code-security-review repository, automatically filters its own findings. It excludes a variety of low-impact and false positive prone results so that the review concentrates on high-impact vulnerabilities. The categories its README names as excluded are:

- Denial of Service vulnerabilities
- Rate limiting concerns
- Memory/CPU exhaustion issues
- Generic input validation without proven impact
- Open redirect vulnerabilities

A false positive here means a reported security issue that is not a real vulnerability.